`alert` in the Rootly plugin for Claude triages a Rootly alert identified by its short ID. The plugin's marketplace listing says to use it when a page comes in. It pulls four things: the alert record, the alert's event timeline, related alerts in the same group, and any incident to which the alert is attached.